**True or false: platform and access claims about the Anthropic Python SDK**

*"Each supported cloud needs its own pip extra."* False. An extra is an optional part of the package, requested in brackets at install time, and most platforms have one. Microsoft Foundry doesn't, because `pip install anthropic` already covers it.

*"Amazon Bedrock and Claude Platform on AWS are installed the same way."* False. Bedrock support comes from `pip install "anthropic[bedrock]"`. Claude Platform on AWS has a separate extra, `pip install "anthropic[aws]"`.

*"Knowing that a project runs on Google Cloud settles which extra to install."* False. Claude Models on Google Cloud exists in two forms, and the deciding detail is the manager of the offering:

```bash
# Claude Models on Google Cloud (Anthropic managed)
pip install "anthropic[google_cloud]"

# Claude Models on Google Cloud (Google managed)
pip install "anthropic[vertex]"
```

*"The `vertex` extra belongs to the Google-managed offering."* True. A developer on the Anthropic-managed offering installs `google_cloud` instead.

*"Some API keys need a workspace named on the request."* True. When a personal key or a service account key is scoped to the organization, the request has to state the workspace ID in a header called `anthropic-workspace-id`. The Python SDK lets you select the workspace through a per-request option.

*"An API key is the only way to authenticate."* False. Workload Identity Federation is among the authentication options as well.

*"Any Python 3 interpreter will do."* False. The SDK requires Python 3.10 or later.